The Default Attack Surface Reduction stage of the Claude Security plugin's attack-surface-analysis skill specifies what its report contains. It gives the pin (the reference from the starting instructions that every reachability claim is relative to), the stage's scope, and measurements in numbers. It lists confirmed candidates with their axis movement, such as 0-click to 1-click, and it lists the gates, the patches that put unused code out of an attacker's reach, each reported as unverified. Unproven, unresolved and refuted items appear separately.